A new group of engineers is forming, and the IT administrator needs to set it up in Sentry and later check who belongs to it. The Sentry API reference in the sentry-api skill of Anthropic's claude-tag-plugins repository uses two different path roots for this. Listing or creating teams happens under the organization:

```
POST /api/0/organizations/{org}/teams/
{"name","slug"}
```

A single team is addressed at `/api/0/teams/{org}/{team}/`, where `members/` shows team membership and `projects/` covers the projects assigned to it. For people across the whole organization she has two lists: `/api/0/organizations/{org}/members/` returns org members with their roles, and `/api/0/organizations/{org}/users/` returns members with linked team info.